Sensitivity label blocking is a feature on Enterprise plans that lets an organization block Microsoft Purview sensitivity labels in Claude. With blocking on, the Claude for Word add-in does not work with a document that carries a blocked label, and it does not upload an attached file that has one. If Claude cannot read a document's label, it does not work with that document either.